**Reference list: `"budget": null` by language**

`"budget": null` removes the budget from a Claude Managed Agents (beta) session, and the removal is irreversible. Each SDK and the CLI express the null in their own way:

- Python: `budget=None`
- TypeScript: `budget: null`
- Ruby: `budget: nil`
- C#: `Budget = null`
- Java: `.budget(Optional.empty())`
- Rust: `.budget(Nullable::Null)`
- Go: `Budget: param.NullStruct[anthropic.BetaManagedAgentsBudgetLimitParam]()`
- PHP: `requestOptions: ['extraBodyParams' => ['budget' => null]]`
- CLI: `--budget null`

Work that paused at the cap resumes automatically after the update.